**Who sees what after the link opens**

Lucía, a freelance bookkeeper, uses an assistant app connected to an accounting tool through the Model Context Protocol (MCP). Instead of asking for her password in the chat, the app offers a link to another site, and she wonders why the detour exists.

This is URL mode elicitation: the tool's MCP server asks the app, the MCP client, to send her to a page in her browser. MCP proposal SEP-1036 (created 2025-07-22, status Final) draws three trust boundaries. The client never sees sensitive data the server obtains this way. The server must independently verify her identity. Third-party services interact with her directly through secure browser contexts. Lucía checks the displayed domain, consents, and finishes in the browser.

The proposal describes the design as accepted; the current MCP specification is the authoritative version.